Getting an application ready for the Eksplane AWS/EKS platform involves four pieces: a Dockerfile, a workload Helm chart with values, an ECR repository, and a pair of CodeBuild projects, for image and release, in `app_deploy`. The Claude marketplace's Eksplane plugin gathers that preparation into a single skill, named `onboard-app`.